Combining a forward proxy with the Helm chart's optional egress policy for a Claude Enterprise MCP tunnel means telling the policy where that proxy is. For one at `10.20.0.15/32` on port 3128, the range and port go in the `anthropic` key, beside the flag that enables the policy:

```yaml
networkPolicy:
  egress:
    enabled: true
    anthropic: {port: 3128, cidrs: [10.20.0.15/32]}
```

An install that doesn't use the egress policy omits `networkPolicy` from `values.yaml`.